The header `anthropic-beta: ce-plugins-2026-09-01` is optional on Create Plugin Version, the Claude Plugins API endpoint through which Claude Enterprise organizations upload a new Plugin version. The endpoint accepts it but does not require it. Leaving it out creates one obligation: the request must then send `anthropic-version`, as this call does.

```bash
curl https://api.anthropic.com/v1/organizations/plugins/$PLUGIN_ID/versions \
    -H 'Content-Type: multipart/form-data' \
    -H 'anthropic-version: 2026-10-21' \
    -H "Authorization: Bearer $ANTHROPIC_API_KEY" \
    -F 'files[]=@/path/to/file'
```